An engineer at a law firm is adding a "find a colleague" box to an internal tool, backed by the firm's Zoom directory. She sees two similar permissions and wonders whether they open different endpoints.

They do not. The classic-scopes reference in the Zoom plugin for Claude, a partner-built plugin in anthropics/knowledge-work-plugins, lists two classic OAuth scopes (named app permissions) under Contacts, and both are associated with a single API, Search company contacts. The difference is whose contacts the description covers:

```
contact:read         View current user's contacts
contact:read:admin   View all users' contacts
```

If the tool looks up contacts for the person who is signed in, `contact:read` matches the description. If it needs to view the contacts of all users, `contact:read:admin` is the match. Her code calls Search company contacts in either case.